The REVIEW.md file of anthropics/anthropic-sdk-python marks three kinds of SDK code as Important review findings. One is a client-side copy of validation that the API does. Another is code that validates, reorders, defaults or drops part of a request the caller built. The third is code that fails on an enum member, union variant or field that the current version of the SDK does not know.